To point Claude Desktop on 3P at Claude Models on Google Cloud (Anthropic managed) without exporting a file from the app, an admin can enter the connection on claude.ai. In the deployment's organization, the page at **Organization settings > Desktop 3P > Connection** takes the **Inference provider**, the **Google Cloud project ID**, the **Claude workspace ID** and the **Credential kind** fields. User onboarding follows **Save changes**. This route is the Enterprise Admin Console, for organizations that use it. Two products deserve a look before saving, if the console manages them: Claude Code outside Claude Desktop ignores the connection, and Claude for Microsoft 365 can't connect through it.